**Telling whether more API keys remain**

After fetching one page of an organization's Claude API keys, a client needs to know whether anything is left in the direction it is paging. A boolean in the response, `has_more`, answers that. Beside it are the keys themselves, as `BetaAPIKey` objects in the `data` array, and the IDs at each end of that array, `first_id` and `last_id`, which are each either a string or null. This is the response shape of the beta List API Keys endpoint, `GET /v1/organizations/api_keys`.